Priya has spent six years building websites for a chain of garden centres, and her manager now wants her to add an AI model to their internal tools. So far her learning plan is forty open browser tabs with no order among them.

Claude Academy has a single course that gives her a sequence: "Building with the Claude API". It begins with accessing Claude with the API, then moves through prompt evaluation, prompt engineering techniques and tool use with Claude. After that come RAG (Retrieval Augmented Generation) and agentic search, features of Claude, the Model Context Protocol (MCP), Anthropic apps (Claude Code and computer use), and finally agents and workflows.

Priya can find it among the courses on Claude Academy at academy.claude.com and start with the first lesson, "Accessing the API".